**Which comes first: deleting the Secret or revoking the token?**

Revoking comes first. After all installs of a Claude Enterprise MCP tunnel run on their new connect token, two leftovers remain: the previous token, still active in claude.ai, and the previous Secret in any cluster where a new one was created. Have an Owner or Primary Owner revoke the token, and afterward remove the earlier Secret from each of those clusters. Neither action starts while an install still depends on the previous token. Together they make up the cleanup stage called **Revoke the old token**.